A school district's curriculum-mapping tool frees a job slot only when it hears a "finished" event on the live stream. After administrators archive or delete a session mid-job, the slot stays occupied forever.

The job is a dynamic workflow run in Claude Managed Agents (beta), a batch of threads that the agent starts for many-piece work. An accepted archive ends each still-open run with `result.type: "stopped"`, but the stream doesn't deliver that run's `workflow_run.status_ended`, nor the `phase_ended` of a phase that was still open. List the session's events after the archive to read them, and release the slot from that listing.

Deletion offers no such record: once a delete is accepted, no `workflow_run` event reports the end of the session's runs. Release the slot when the delete succeeds. Either request might also be refused with a 400 while a run is open.